With a Claude Managed Agents (beta) session already created, a Go program still has to hand the agent its task. One call does it: the instruction sits in a text block, inside a user message, inside a list of events, addressed to `session.ID`. The result can be discarded with `_`, while `err` needs a check. The method is `client.Beta.Sessions.Events.Send` from the Anthropic Go SDK.

```go
_, err = client.Beta.Sessions.Events.Send(ctx, session.ID, anthropic.BetaSessionEventSendParams{Events: []anthropic.BetaManagedAgentsEventParamsUnion{{OfUserMessage: &anthropic.BetaManagedAgentsUserMessageEventParams{Content: []anthropic.BetaManagedAgentsUserMessageEventParamsContentUnion{{OfText: &anthropic.BetaManagedAgentsTextBlockParam{Text: "Review the auth module"}}}}}}})
if err != nil {
    panic(err)
}
```

Open the event stream before this line runs, or early events are missed.